# Questions and answers: slash commands from Claude Code 2.1.110 and 2.1.111

**What happens when `/effort` is typed with nothing after it?**
`/effort` tunes speed versus intelligence. Claude Code 2.1.111 (April 16, 2026) gave the bare command an interactive slider. Arrow keys stepped through the levels, and pressing Enter confirmed one.

**Can Claude Code follow a terminal that switches between dark and light?**
The "Auto (match terminal)" theme, added in 2.1.111 and selected from `/theme`, matched the terminal's dark/light mode.

**How can skills be ordered by size?**
In 2.1.111 the `/skills` menu learned to sort by estimated token count. The `t` key toggled that ordering.

**Is there help with writing an allowlist?**
Yes. The `/less-permission-prompts` skill shipped on April 16, 2026. It went through transcripts, found common read-only Bash and MCP tool calls, and proposed an allowlist in priority order for `.claude/settings.json`.

**Does flicker-free rendering require a new conversation?**
No. Version 2.1.110 (April 15, 2026) introduced the `/tui` command along with a `tui` setting, and `/tui fullscreen` made the switch within the same conversation.

**Can auto-scroll be turned off?**
For fullscreen mode, 2.1.110 added a config named `autoScrollEnabled` that disabled conversation auto-scroll.

The commands from these answers, as typed in a session:

```
/effort
/theme
/skills
/less-permission-prompts
/tui fullscreen
```